`bash_code_execution_tool_result` is the content block to read when you need the ID of a file that a skill or the code execution tool just created. It appears in the Claude Messages API response that produced the file and carries the new `file_id`. Pass that ID to the Files API download method, then write the result to disk. With the Anthropic Python SDK:

```python
file_content = client.files.download(file_id)

file_content.write_to_file("downloaded_file.txt")
```

The same call on a file that you uploaded yourself returns a 400 error.